Security Center on Claude Enterprise

Security Center is a feature of Claude Enterprise that gathers an organization's security settings in one place. Anthropic announced in the Claude changelog that it had become generally available, describing it as a way to see where an organization's security settings stand on one page.

Its scope spans three Claude products: chat, Cowork, and Claude Code. Enterprise Owners can review the security settings for all three, and so can members whom the Owners choose.

The page is organized around controls. Every control displays its current value, which is how the organization has it configured now. Some controls also display a recommended value, but only where one configuration is clearly better than the alternatives. A reader should therefore not expect a recommendation beside every control, although a current value is always present.

Anthropic describes Security Center as guidance based on Anthropic's configuration best practices. It is not a certification, and it does not guarantee compliance with any law or standard. A recommended value reflects Anthropic's view of the better configuration, and matching it does not certify the organization against a legal or industry requirement.